A car dealership's listing tool has always encoded vehicle photos and packed them into each request to Claude. Now that the photos are hosted on the dealership's website, the developer wants to send links instead and is unsure which of the old fields to carry over.

Anthropic's Python vision example for the Messages API shows both shapes of the `source` object, the part of an image block that says where the picture comes from. The `base64` version has three fields, and the `url` version has two:

```python
# Embedded picture
{"type": "base64", "media_type": "image/jpeg", "data": image_data}

# Linked picture
{"type": "url", "url": "https://example.com/sedan.jpg"}
```

Here `image_data` is the base64-encoded picture as a string. To match the example, the developer changes `type` to `"url"`, adds the `url` field, and removes both `media_type` and `data`. The surrounding block keeps `"type": "image"`.